**Zoom's classic Chat scopes: an introduction**

An OAuth scope is a named permission that an app requests so that it can call certain APIs. The Zoom plugin in Anthropic's knowledge-work-plugins GitHub repository, a Claude plugin for planning, building and debugging Zoom integrations, carries a catalog of Zoom's classic OAuth scopes at `skills/oauth/references/classic-scopes.md`. The catalog is drawn from developers.zoom.us/docs/integrations/oauth-scopes/ and gives each scope a short description and a list of associated APIs. Its Chat category includes the scope families `chat`, `chat_channel`, `chat_contact` and `chat_event`.

The `chat` family centers on shared spaces and custom emojis. Its read scope, `chat:read` ("View Chat Message Info"), lets an app list shared spaces along with their members and channels, get one shared space, list custom emojis, list a channel's pinned history messages and call Get file info. Its write scope, `chat:write` ("Manage Chat Message Info"), covers changes: creating and deleting shared spaces, updating their settings, adding and removing members, promoting members to administrators and demoting administrators, transferring ownership and moving shared space channels. It also covers adding and deleting custom emojis, deleting a chat file and performing operations on a channel's messages.

The contact and event families are much smaller. `chat_contact:read` ("View current user's team chat contact information") has two APIs, Get user's contact details and List user's contacts. The scopes `chat_contact:write` and `chat_contact:write:admin` each have only Send new contact invitation. In the event family, `chat_event:write` ("Manage your chat event info") is tied to one API, Star or unstar a channel or contact user.